**Questions and Answers: People and AI Agents at Kodif**

Kodif is a customer support automation platform that uses Claude in Amazon Bedrock. These answers draw on Anthropic's case study of the company.

**Does Kodif expect AI to replace support staff?**
CEO Chyngyz Dzhumanazarov predicted that AI agents will handle most support work in the next few years, and that humans will move to an oversight role managing those systems. He said the company wants to elevate customer service jobs, not eliminate them.

**How can a person oversee an AI agent?**
Kodif emphasizes explainable interfaces that let human operators understand and monitor AI decisions. It shows detailed reasoning for every AI action. Support teams use that reasoning to debug issues and to improve their knowledge base in real time.

**What help do support agents get with tickets?**
Claude analyzes incoming tickets, understands the customer's intent, and generates responses from knowledge base articles. The system brings in context from previous tickets and relevant documentation.

**How much of Dollar Shave Club's support is automated?**
The case study is inconsistent on this client. Its summary list says that Kodif automates 65% of Dollar Shave Club's support tickets, while its discussion of results says 75%.

**Why does Kodif think tickets matter outside the support team?**
Dzhumanazarov said: "There's no such thing as customer service data. Customer service data is a mirror reflecting the state of your whole business." In his view, support can be more than a cost center, because it can be a source of insights and revenue.